The Claude Enterprise Analytics API, combined with a dashboard chart, shows how things changed for the same members after they moved to unified Claude, which joins chat and Claude Cowork. Its usage and cost data (beta) gives spend by day for those members before and after. Its activity data shows how much of their unified Claude activity is chat and how much is sessions. The "How agentic is their work?" chart (beta) in Analytics adds the wider view across products. Only the Primary Owner can turn on the API and create the key.